Something looks inconsistent at an architecture firm. After IT barred a rendering service across the Slack workspace, one project channel kept using its saved key, while a second project couldn't save a key for the same service at all.

This follows from how Claude Tag handles a block entry on port 443. Adding a new credential for the blocked host fails with `credential_host_restricted` if any of the organization's Bundles holds such an entry. Credentials that already exist follow the order of precedence, which settles cases where several entries or credentials match. A channel's Bundles rank ahead of its workspace's Bundles, and at the same level a block entry wins. An existing credential in the first channel's Bundle therefore outranks the workspace's block.

To stop that access, IT must review existing credentials too. The Claude Tag API is in beta for Claude Enterprise organizations only.